Halfway through a long migration of a school timetabling system, a developer notices that she started the agent run without any spending ceiling. She wonders whether one can be attached now that the work is underway.

It cannot. The ceiling in Claude Managed Agents (beta `managed-agents-2026-04-01`) is the session budget, a hard spend cap, and it is create-only. It can be added only in the `POST /v1/sessions` request that creates the session. A cap that already exists can later be changed or removed through `POST /v1/sessions/$SESSION_ID`, but a session begun without one stays without one. For future migrations, her raw HTTP create body includes the budget from the start, here $25.00 written in cents:

```json
{
  "agent": { "type": "agent", "id": "agent_abc123" },
  "environment_id": "env_abc123",
  "budget": {
    "type": "limit",
    "max_list_cost": { "amount": "2500", "currency": "USD" }
  }
}
```